Every Friday, an office manager named Helen opens a supplier's website, reads the current order list, and enters quantities into a long web form. She would like to tell Claude what to enter and have it handle the page.

The built-in browser in Claude Desktop on third-party (3P), announced in Anthropic's Claude changelog on Sep 17, 2026, covers this kind of work. 3P is the version of Claude Desktop that sends model inference through a provider the organization configures. With the browser, people can direct Claude to do four things on the sites they work in: read pages, click, type, and fill in forms.

Helen needs her admin to turn the browser on first, since it is off by default. After she approves the supplier's site, she can direct Claude to read the order list, click through to the form, and fill it in.